A missing **HIPAA compliance** card in the Claude Console can be a matter of timing on Claude Models on Google Cloud (Anthropic managed): its appearance can lag the start of negotiated pricing by a day or longer. Also check whether the negotiated pricing with Anthropic is active, whether the organization is free of zero data retention (ZDR), and whether you opened the Console with `roles/claude.admin`. Those three conditions are required to enable HIPAA readiness. Your Anthropic account representative or the Anthropic sales team is the contact when a condition isn't met or the card still hasn't appeared.